**I already group my Claude cost report by description, yet some rows have no model or service tier. Is the data broken?**

It's working as designed. In the Claude API's legacy `GET /v1/organizations/cost_report` results, five fields describe token costs only:

- `context_window`: `"0-200k"` or `"200k-1M"`
- `service_tier`: `"batch"` or `"standard"`
- `speed`: `"standard"` or `"fast"`
- `token_type`
- `model`

All five are `null` in two situations: when the request doesn't group by `description`, and when the item is a non-token cost. Since you do group by description, check whether the empty rows have a `cost_type` other than `"tokens"`. There is one more case for `model` alone, which is also `null` for token costs that have no model ID.